# Design Note: Network and Runtime Controls for an MCP Tunnel Deployment

**Scope.** This note covers our MCP tunnel on Claude Platform (research preview). The tunnel stack is what we deploy ourselves, including the proxy and cloudflared.

**Premise.** We inherit outbound-only connectivity, end-to-end encryption and IP validation from the tunnel architecture. Our own configuration and operations decide the rest, so the following decisions are ours to enforce.

**Decision 1: narrow `upstream.allowed_ips`.** The proxy relies on this setting as its main guard against SSRF (server-side request forgery). We list the tightest CIDR ranges that include our MCP servers and nothing wider.

**Decision 2: limit what the stack can reach.** The proxy and cloudflared may contact only the destinations named in the MCP tunnel network requirements. On Kubernetes we enforce that with NetworkPolicy. Any Docker Compose deployment gets host firewall rules to the same effect.

**Decision 3: controlled image updates.** Images are pinned by SHA-256 digest. One owner tracks new proxy releases so that the pinned images stay current.

**Decision 4: alerting.** Logs from the tunnel stack are monitored, with alerts on warnings, errors and unusual traffic patterns.

**Decision 5: credential handling.** The server certificate and the tunnel token rotate on a regular schedule, and at once if we suspect compromise. While stored, private keys and tunnel tokens fall under our organization's existing secrets-management practices.